**An old session still has the tool you took away**

An operator edits a paused agent's tool list on a self-hosted Claude Managed Agents server, unpauses it, and finds that an older session can still call the removed tool. This is expected, because running and idle sessions that already exist retain the tools from their start. The fix belongs before the unpause: with the agent at `paused`, update the tools of every existing session individually, or archive the sessions that you no longer need after copying their files.